**A long-running session that has partly outlived retention**

Consider a local session, meaning one run on a user's machine, whose first calls are past the retention period while its later calls are still inside it. The Compliance API, available for this purpose to Claude Enterprise organizations, still returns a transcript from the local session messages endpoint. One placeholder leads the transcript, however many early calls expired, and the retained messages come after it. The placeholder is recognizable by its `provenance` object: the type is `content_unavailable` and the `reason` is `retention_elapsed`.